**Q: I'm new to Claude Code. After an hour of discussion I want to hand off a side task, but explaining everything to a blank subagent seems painful. Is there a better way?**

What you want is a fork. In Claude Code, a fork is a kind of subagent that inherits the entire conversation so far. A non-fork subagent starts fresh and works from the prompt it is passed, while a fork already has the hour of discussion behind it.

Forks suit two situations. One is yours: any other subagent would need too much background before it could be useful. The other is experimentation, when you want to try several approaches in parallel and have each begin from the same starting point.